Automated sync in a tool such as Argo CD must be turned off while you install the egress gateway, `cma-egress`, in a self-hosted Claude Managed Agents deployment on Kubernetes. Left on, the tool can undo your changes and restart what you stop. Keep sync off until everything runs again and the manifests that the tool deploys from match what you deployed.